`review` is the name ending of an IAM role that works across four prefixes of your Amazon S3 bucket in Enterprise Frontier Safeguards (beta) customer-owned storage. Under `review-cases/`, it writes, reads, and lists Safety Cases. It writes summaries to `review-summaries/` and Safety Notices to `review-notices/`. Under `review-responses/`, it reads and lists your team's responses, but it can't write, change, or delete one. It can permanently delete cases, summaries, and Safety Notices, and it can't read a Transcript. Its KMS key permissions are `kms:GenerateDataKey` and `kms:Decrypt`.